# Leaving Claude Opus 4.6 for Claude Opus 5.6: two limits to recompute

A pipeline tuned for Claude Opus 4.6 may carry size assumptions that no longer hold on Claude Opus 5.6.

**1. Get a report before any edits.** The `/claude-api` command accepts instructions in ordinary language, including a read-only review:

```text
/claude-api list what breaks moving to claude-opus-5-6. Don’t edit code.
```

**2. Redo the input arithmetic.** The current tokenizer arrived with Claude Opus 4.7. Models before it fit about 750k words in 1M tokens, and 200k tokens is roughly 150k words. On the current tokenizer, the 1M-token context window of Opus 5.6 holds around 555k words, or 2.5M Unicode characters. A 700k-word corpus that measured about 930k tokens before comes to roughly 1.26M tokens now and has to be split. Any chunker that converts words to tokens with a fixed ratio needs the new figure.

**3. Look for the long-output beta header.** On the Message Batches API, `output-300k-2026-03-24` allows up to 300k output tokens for Claude Opus 4.6, 4.7, 4.8, 5 and 5.5, Claude Sonnet 4.6, 5 and 5.5, and Claude Haiku 5.5. Opus 5.6 is not among the supported models. Its stated maximum is 128K tokens on the synchronous Messages API, so plan very long outputs as several requests or keep that job on a listed model.

**4. Make the change.**

```text
/claude-api migrate this project to claude-opus-5-6
```

**5. Revisit the prompts.**

```text
/claude-api update this project’s prompts for claude-opus-5-6. Only fix behavior that I confirm.
```